**Why the header button reads "Done commenting" in a Claude deck or design**

When the artifact panel's header shows "Done commenting" where "Comment" used to be, and keyboard focus has jumped into the artifact, the button has been pressed. On a Mac, either Return or Space presses it, and on Windows, either Enter or Space does. From that point, whatever you pick next in the Claude Slides deck or Claude Design design receives a comment. This state is called comment mode. Both templates come with Free, Pro, Max, Ultra, Team, and Enterprise plans (on by default for Enterprise starting October 15, 2026).